Anthropic's deal-sourcing skill, from the private-equity plugin in anthropics/financial-services, keeps the user in control at three points. Claude is told always to present the company shortlist for user review before drafting emails. It is told never to send emails without explicit user approval. If the user's firm intro or investment criteria aren't clear, Claude is told to ask before drafting.